**`rbac_group_owner_access_unconfirmed` error**

`rbac_group_owner_access_unconfirmed` is an error code that the Claude API's Create Invite endpoint (`POST /v1/organizations/invites`) returns with HTTP status 400 in `error.details.error_code`. It means the API could not finish checking whether an RBAC group in the request grants owner access, so it made no change. Retrying the same request will not help. The change must instead be made in the organization's admin settings in Claude.